**Pricing, retention, and role: a three-part check**

Is your negotiated pricing with Anthropic active? Is the organization free of a zero data retention (ZDR) arrangement? Did you open the Claude Console with the IAM role `roles/claude.admin`? On Claude Models on Google Cloud (Anthropic managed), all three answers need to be yes to switch on HIPAA readiness in the Console. The step is one-way, since the configuration stays in place for good and an administrator has no means of turning it off.